**Code review: anything risky about the request options in the last argument?**

*A pull request uses `query`, `body` and `headers` as per-request options with the Anthropic TypeScript SDK. The author says they layer on top of the normal parameters.*

That holds for `headers`, which adds headers. The other two overwrite what the method would have sent.

- **`query`** replaces any query parameters that the method sends, so the author has to include those in the object too.
- **`body`** replaces the whole request body. Used on `client.messages.create()`, it drops `model` and `messages`.

Their proper use is on calls that silently ignore extra parameters, such as a batch retrieval:

```typescript
client.messages.batches.retrieve(id, {}, { query: { baz: "value" } });
```

Look for any call in the diff where an overwritten value isn't restated.